Two years of growth left a real estate listings company with agents on different models: a photo-caption checker on `claude-haiku-5-5`, a neighborhood researcher on `claude-opus-4-7`, and a pricing analyst on `claude-fable-5-2`. An engineer wants every agent to pace itself against a token allowance and wonders which ones must change models first.

None of the three has to. Task budgets, a beta feature enabled with the `task-budgets-2026-03-13` header, give Claude an advisory token budget for a whole agentic loop on these models:

- Fable: `claude-fable-5-2`, `claude-fable-5-1`, `claude-fable-5`
- Mythos: `claude-mythos-5-2`, `claude-mythos-5-1`, `claude-mythos-5`, `claude-mythos-preview`
- Opus: `claude-opus-5-6`, `claude-opus-5-5`, `claude-opus-5`, `claude-opus-4-8`, `claude-opus-4-7`
- Sonnet: `claude-sonnet-5-6`, `claude-sonnet-5-5`
- Haiku: `claude-haiku-5-5`

Since all three models are listed, the engineer adds `task_budget` to `output_config` in each agent's requests and includes the header.